**It fired, but did it work?**

Jonas, a technical writer, wrote a set of instructions for turning commit history into release notes and saved it as a Claude Code skill, a `SKILL.md` file that Claude uses when relevant. He asked for release notes, watched the skill activate, and told his team it was finished.

The activation proved less than he thought. Seeing a skill trigger shows that Claude found it, not that it did what Jonas intended. To know the skill works, he needs to measure two things separately:

1. **Invocation**: does Claude invoke the skill on the prompts it should?
2. **Output**: when Claude does invoke it, does the result match what he expects?

The check for both is a baseline comparison. Jonas collects a few realistic prompts, runs each in a fresh session with the skill available and again with it turned off, and compares the results.